Two people who connect different PubMatic accounts to Claude may see different tools. A Publisher, a Buyer or Activate Advertiser, and a Demand Partner each have their own capabilities, and any tool that the authenticated account is not entitled to stays out of view. Advertiser fee transparency, as one case, is assigned to Buyer or Activate Advertiser accounts. This account-based filtering is how the PubMatic MCP connector, a Model Context Protocol integration in the Claude marketplace, determines tool availability.